**Q: I handle social for a small shop and I'm juggling way too many apps. Which networks does Helena by Enrich Labs cover, and what can it do with a post?**

Five networks are named in the Claude marketplace listing for Helena by Enrich Labs: Instagram, TikTok, LinkedIn, X and Facebook. For those networks, the listing says that Helena drafts posts, schedules them and publishes them. Helena is an autonomous AI marketing agent that the plugin connects to Claude, so you handle this from a single chat. It works with the brand and integrations already connected to your Enrich Labs account. One limit matters for social work: the connector does not provide AI image, video or audio generation.